Of all the ways an 8D report can be rejected, the single most predictable is proposing an action that has already failed once. That ranking is a claim made by the Claude for Manufacturing plugin, in the 8D reference of its root-cause-capa skill. An 8D is a fixed format of eight disciplines sent to a customer. The risk arises at D7, which covers preventing recurrence: if a recurrence check has found that an earlier corrective action failed, the skill has Claude address why it failed instead of putting it forward again.